Given a customer's user profile ID (`uprof_...`) and the ID of the eligibility list version they matched (`elst_...`), a short Python function can record on the Claude API that the customer qualifies for zero data retention (ZDR) and return the resulting mark:

```python
import anthropic

client = anthropic.Anthropic()

def mark_eligible(profile_id, list_version_id):
    profile = client.beta.user_profiles.update(
        profile_id,
        policy_attestations={
            "efs_edc_20261119": {
                "type": "list",
                "eligibility_list_id": list_version_id,
            },
        },
        betas=["platform-efs-attestation-2026-11-05"],
    )
    return profile.policy_attestations
```

The beta must be passed explicitly here, in the SDK and in the CLI alike, and leaving the header off produces a `400` error. The method doing the work is `client.beta.user_profiles.update`.